Over a year, the instruction file behind a retailer's reporting assistant has grown to 1,200 lines covering revenue, sales pipeline and product usage. It is the `SKILL.md` of an Agent Skill, so a simple revenue question brings all of it into Claude's context window, where it competes with the conversation history.

The `SKILL.md` body should stay under 500 lines for optimal performance. Content beyond that should be split into separate files through progressive disclosure, in which Claude loads a file only when the task needs it:

```
bigquery-skill/
  SKILL.md
  reference/finance.md
  reference/sales.md
  reference/product.md
```

`SKILL.md` becomes an overview pointing to the reference files. For a revenue question, Claude reads `reference/finance.md`, while the other two stay on the filesystem and consume zero context tokens until needed.